`cold-start-interview`, the setup skill of the ip-legal plugin in Anthropic's claude-for-legal repository, describes the experience it wants a lawyer to have. The lawyer should leave the conversation "feeling like they just onboarded a sharp new paralegal who asked exactly the right questions." The skill also says they should never see a YAML config file. What they should see is a document about their own practice, editable in plain English.